**The LegalZoom Connector for Claude**

LegalZoom has a connector in the Claude marketplace, listed under the tagline "Attorney guidance & tools for business & personal needs." The listing's opening line states the idea behind it: "AI-powered document review meets attorney guidance." The connector therefore has two halves, an automated review of legal documents and a route to human attorneys, and it addresses personal matters as well as business ones.

*The review half.* According to the listing, connecting to LegalZoom gives a user real-time scans of legal documents. A scan looks for two things, critical risks and important clauses. The connector also advises on when to engage an attorney and lets the user share notes in advance. The listing says that scanning, advice on timing and note sharing all take place within one workflow.

*The attorney half.* Some matters call for more than a scan. When a matter requires professional expertise, the listing says, users will be routed directly into LegalZoom's network of vetted attorneys. It describes the guidance available there as timely and jurisdiction-specific. The routing is conditional: it is tied to matters that need a professional.

*Range of matters.* The listing marks out its scope with two examples, contract questions and small business matters, and claims that across this range LegalZoom helps users get the right support "quickly and securely." These descriptions of speed, security and attorney vetting are the listing's own claims about the service.